`create()`, the non-streaming request method in the Claude API Rust SDK, fails before sending when `max_tokens` is above 21,333 and the default timeout is in use. The request never goes out in that case. Requests with an output limit over 21,333 should be streamed with `create_stream(params)` instead, as in this example with a limit of 64000.

```rust
let params = params.max_tokens(64000);
let mut stream = client.messages().create_stream(params).accumulate().await?;
let message = stream.final_message().await?;
```